Lena's backup script at a small game studio guesses what each attachment in a Claude project is by looking at the end of its name: `.txt` means text, and anything else means a binary download. She would rather not depend on names.

The Claude Compliance API removes the guesswork. Every entry returned by List project attachments (`GET /v1/compliance/apps/projects/{project_id}/attachments`) carries a `type` field that acts as the discriminator, the value that tells the two attachment kinds apart. `"project_file"` marks a binary file, described by a `ProjectFile` object. `"project_doc"` marks a plain text document, described by a `ProjectDoc` object. Lena branches on `type`: `project_file` entries go to `GET /v1/compliance/apps/chats/files/{claude_file_id}/content`, and `project_doc` entries go to `GET /v1/compliance/apps/projects/documents/{claude_proj_doc_id}`.